**Q: I've run IT at nonprofits for years. My understanding is that HIPAA-readiness for Claude is available on Team as well as Enterprise. Does Anthropic's nonprofit admin webinar back that up?**

It doesn't. According to Anthropic's webinar "Claude for Nonprofits: An Admin's Guide to Data Handling and AI Policy," HIPAA-readiness applies on Enterprise only, so it does not extend to Team. The session explains where HIPAA-readiness applies as part of a wider topic: how to think about donor, client and health information. The webinar is available on demand and is aimed at the admin responsible for a nonprofit's Claude settings.